Three different engineers have edited the instructions for an internal IT helpdesk bot built on the Claude API. One paragraph says to always ask for the laptop model, another says never to ask follow-up questions, and the tone rules appear twice. The current owner suspects that all this text slows replies, and she has begun marking lines to cut by gut feeling.

The `/claude-api prompt-audit` subcommand gives her a reference to work from. It reviews prompt text against pattern tables, which identify instructions that are dated, repeated or contradict each other, and against a keep list. It is the tool for cases where the prompt text itself is the latency lever, meaning the thing to change to shorten the wait. Each edit that it suggests remains a proposal until the project's eval shows quality held and a measurement shows the wait fell.